One sign-in choice, showing the agency's own gateway address, is what a not-yet-signed-in user should meet on a device whose managed settings point Claude Code at Claude for Government (early access). An administrator can test this by having such a user launch `claude` from a terminal. If the person ran Claude Code on the machine earlier, they also enter `/login` at the Claude Code prompt. The check passes when nothing is offered except the screen titled **Cloud gateway**.